**Q: I've converted my contract to markdown. With the resume-generator demo's docx skill, I can note the markdown line number of each edit and use that to find it in the XML, right?**

No. The docx skill in the resume-generator demo of anthropics/claude-agent-sdk-demos says "DO NOT use markdown line numbers", because they don't map to the XML structure inside the .docx file. It lists four ways to locate a change in the XML instead:

- Section or heading numbers, such as "Section 3.2" or "Article IV"
- Paragraph identifiers, if the paragraphs are numbered
- Grep patterns with unique surrounding text
- Document structure, such as "first paragraph" or "signature block"